A manifest, the skills, a readme, and a license should all be present in a plugin export before you submit it to Anthropic's directory. After Claude hands you the zip for a plugin you built through Create with Claude in claude.ai or the Claude desktop app, download it and confirm each one. The manifest is at `.claude-plugin/plugin.json`, the skills are in the `skills/` folder, and the remaining two files are named `README.md` and `LICENSE`.